**Q: I've done plenty of mobile work but never used Zoom's React Native package. My guess is that it's a JavaScript layer over the native SDKs, with a bridge between them. Right?**

That matches how the `zoom-meeting-sdk-react-native` skill describes it. The skill, found in the partner-built Zoom plugin in anthropics/knowledge-work-plugins, says the architecture of the Zoom Meeting SDK for React Native consists of a JS wrapper, a native bridge, and the iOS/Android SDK layers.

The JS wrapper is the surface of `@zoom/meetingsdk-react-native`, with methods such as `initSDK(config)` and `joinMeeting(config)`. The skill covers the structure in `concepts/architecture.md` and keeps a separate reference, `references/native-bridge-notes.md`, for behavior differences and gotchas.